On her first day with a new MacBook, Anneke clones her team's transit app and asks Claude in Claude Code Desktop to launch it on a simulated iPhone. No device view opens.

That view is the iOS Simulator pane (public beta, macOS). It depends on Apple's simulator tooling, which the desktop app doesn't include, so a fresh machine may lack it. Anneke should confirm three things:

- Xcode is installed.
- The iOS simulators are installed.
- The Xcode version is a recommended one: Xcode 26.x or Xcode 27. The pane works with either.

With several Xcode installs, the pane uses whichever one `xcode-select` points at. This command prints the Developer folder of the selected install:

```bash
xcode-select -p
```